Covering a domain together with all its subdomains takes two entries in a Claude Managed Agents environment with `limited` (deny-by-default) networking. The entry `*.example.com` takes in every subdomain yet leaves out `example.com`, while the plain entry `example.com` is an exact match that misses `www.example.com`. Both go in the `allowed_hosts` array of the JSON `networking` block:

```json
{
  "networking": {
    "type": "limited",
    "allowed_hosts": ["example.com", "*.example.com"]
  }
}
```